A regional sales director at a logistics software firm spends Monday mornings piecing together what happened on last week's calls and which deals moved. She already uses Claude for drafting and wonders whether she can put those questions to it directly. The Claude marketplace on claude.com lists a plugin for this purpose called Sybill, whose headline reads "Ask AI about your sales calls, deals & pipeline." Sybill's listing describes the product as "the context layer for your revenue org," where a revenue org is the part of a company that brings in sales. That phrase is Sybill's own description of itself. To use it, she opens the listing at https://claude.com/marketplace/plugins/sybill and selects "Add to Claude," which opens in a new tab. According to the listing, she can ask about her sales conversations, deals and pipeline once Sybill is connected to Claude.